The Claude Cookbook's Slack data analyst bot for Claude Managed Agents installs five Python packages in one notebook cell, with the Anthropic Python SDK required at version 2.0.0 or later:

```python
%pip install -q "anthropic>=2.0.0" python-dotenv slack_bolt requests markdown-to-mrkdwn
```

Its setup code then creates two objects. `Anthropic()` is the Claude client, and `App` from `slack_bolt` is the Slack app, authenticated with the bot token held in the `SLACK_BOT_TOKEN` environment variable.

```python
import os
from anthropic import Anthropic
from slack_bolt import App

client = Anthropic()
app = App(token=os.environ["SLACK_BOT_TOKEN"])
```